Should a `lapsed` attestation be stored with a higher severity than an `attested` one? Not when Anthropic Compliance API Security posture activities are converted to Open Cybersecurity Schema Framework (OCSF) 1.6.0 events. If one kind of activity deserves a more urgent alert, express that priority in the detection rule that raises the alert. The events themselves are uniformly Informational, so both of these, like every other mapped Security posture event, have `severity_id` set to `1`.